Hana, a freelance developer, has two lunch breaks free this week. She has heard colleagues talk about helper agents and about giving agents skills, and she wants something short on each topic. She also hopes to add a credential to her portfolio.

Two courses in the "Learn the products" group of Claude Academy match the topics. "Introduction to subagents" runs 4 lessons in 45 min, and "Introduction to agent skills" runs 6 lessons in 1 hr. Each fits a break of about an hour.

The credential is another matter: neither course is listed with a quiz or a completion badge. For a badge from the same group at academy.claude.com/courses, Hana could pick "Claude Code in action" (9 lessons, 1 quiz, 1 hr), which does list one.